**Is there a way to have Claude's prompt cache already filled before anybody types a message in my app?**

Yes, and the technique is called cache pre-warming. Before a real user request happens, send a Messages API request with `max_tokens: 0` and a `cache_control` breakpoint, which is the marker showing where the cached prefix ends. The Claude API reads the prompt into the model, writes the cache at that breakpoint and returns without generating output.

Use it to load your system prompt or tool definitions ahead of time. The first user interaction would otherwise be a cache miss, and pre-warming can reduce that latency penalty and lower time-to-first-token (TTFT). A pre-warm request is rejected with `invalid_request_error` if it sets `stream: true`, `thinking.type: "enabled"`, `output_config.format`, or a `tool_choice` that forces tool use (`"tool"` or `"any"`).